**Q: I'm new to Managed Agents on Amazon Bedrock. I have a session and one of its threads, and I'd like a list of what has gone on in that thread. Which call gives me that?**

The call you want is List Session Thread Events, part of Anthropic's beta Managed Agents API for Amazon Bedrock. It lists the thread's events:

```
GET /anthropic/v1/sessions/{session_id}/threads/{thread_id}/events
```

Put the session's ID in `{session_id}` and the thread's ID in `{thread_id}`, and end the path with `/events`. One warning applies when you process the list: the result of a built-in tool call can be a `user.tool_result` event or an `agent.tool_result` event, so your code should handle both.